**Q: Beginner here. I want the `request-id` header from an async Claude Messages call and also the normal message object. How do I write that with the `anthropic` Python SDK 1.x?**

Use `.with_raw_response`, which gives you the HTTP response object instead of the parsed message. On an async client such as `AsyncAnthropic`, that object is an `AsyncAPIResponse`:

```python
raw = await client.messages.with_raw_response.create(
    model="claude-opus-5-6",
    max_tokens=256,
    messages=[{"role": "user", "content": "Why is the sky blue?"}],
)
print(raw.headers["request-id"], await raw.text())
message = await raw.parse()
```

The request itself is awaited, and so are `text()` and `parse()`, because they read the body. `raw.headers` is a plain attribute and takes no `await`. Snippets that show `raw.text` and an unawaited `raw.parse()` on an async client were written for 0.x.